**How do I remove the system prompt from an existing agent in Claude Managed Agents? Leaving `system` out of the update did nothing.**

Omitting a field from `POST /v1/agents/{id}` preserves its stored value, which is why the prompt stayed. To clear it, send `null` explicitly:

```http
POST /v1/agents/agent_abc123

{"version": 2, "system": null}
```

An agent has four scalar fields: `model`, `system`, `name` and `description`. Supplying any of them replaces the stored value. Only `system` and `description` can be cleared with `null`. You can give `model` and `name` new values, but you cannot clear them. The optional `version` in this request makes the API return a 409 if the agent's current version isn't 2.